Privilege can be waived when a document built from privileged diligence materials is shared beyond the privilege circle. That risk attaches to a pre-delivery working draft of a material contracts disclosure schedule, and also to the internal consent overlay that tracks which scheduled contracts need consent, because each takes on the privilege and confidentiality status of the diligence it came from. The warning is given by the `material-contract-schedule` skill in the corporate-legal plugin of the GitHub repository anthropics/claude-for-legal.